**Last week I added a couple of plugins on the claude.ai plugins page. I've now started using Claude Code, and I figured its command line only deals with plugins installed from the terminal. Do I need to set mine up again there?**

No reinstall is needed. Each plugin you add in claude.ai or the Claude desktop app is saved to your Claude account, which makes it available in Claude Code and Cowork too. The plugins you can manage from the Claude Code command line include the ones synced from your account. "Install plugins" in the Claude Code docs explains command-line management, and "Synced plugins" is the place to look if a plugin you added doesn't appear in Claude Code.